**Seeing merged settings, their origin and the raw layers**

Three questions come up when debugging Claude Code configuration from a TypeScript Agent SDK app: what value won, where it came from, and what each layer said before merging. One object, `ResolvedSettings`, answers all three. The winning values sit in `effective`, the origin of every top-level key sits in `provenance`, and the unmerged layers sit in `sources` as `{ source, settings, path?, policyOrigin? }` entries, with the lowest-precedence source first and the highest last. The function that produces this object is `resolveSettings()`, which is alpha, so its shape may still change.